**Getting summary text out of a Claude Messages API response in Python**

*I printed `response.content` expecting a string and didn't get one. How do I pull out the summary?*

The `content` attribute holds content blocks, and each block has a `type`. Anthropic's legal summarization examples for the Python SDK select the first block whose type is `"text"` and read its `text` attribute:

```python
import anthropic

client = anthropic.Anthropic()
document_text = "..."  # text extracted from your agreement

response = client.messages.create(
    model="claude-opus-5-6",
    max_tokens=16000,
    messages=[
        {"role": "user", "content": f"Summarize this agreement:\n{document_text}"},
    ],
)

summary = next(block.text for block in response.content if block.type == "text")
```

The generator expression skips any block of another type, and `next()` stops at the first match, so `summary` holds the text of the first text block only.